When Claude Tag stays silent in the group DMs of a Slack workspace, the workspace's version is one thing to check, including a value that it inherits from the **Slack** page. The fix is made on the workspace's page under **Claude's access > Channels**, where the **Advanced** tab holds **Claude Tag version** and it needs to read **New**. The value that prevents group DM responses is **Legacy (disabled)**.